Microsoft Foundry is one of four platforms whose prompt caching listing for Claude contains only the Messages API. The other three are Amazon Bedrock, Amazon Bedrock (bedrock-runtime), and Claude Models on Google Cloud (Google managed). On all four, Messages API prompt caching, which reuses prompt prefixes after an opt-in with `cache_control`, is Available for all models. Managed Agents is not listed for these platforms.